Which endpoints receive a workspace's OpenTelemetry spans in an Anthropic organization depends on two conditions: the destination has to be enabled, and it has to cover that workspace. Every destination meeting both conditions gets the spans. Ownership sits at the organization level, since the organization is what a destination belongs to. In Anthropic's Terraform provider these objects are telemetry destinations, read with the `anthropic_telemetry_destination` data source.